The CSV formula-injection defense in Anthropic's `diligence-grid` template is carried out by the `grid-writer` worker, and the README calls it mandatory, not optional. Every cell that `grid-writer` writes, whether a value, verbatim quote, location, document name or column label, has its first character checked against `=`, `+`, `-`, `@`, tab and carriage return. A cell that matches is prefixed with a single apostrophe before it lands in the CSV.